Members of a beekeeping association get sensible answers about swarm control from their club's assistant, but no reply says which guide it drew on. The developer sends each guide to the Claude Messages API as a `search_result` content block with `type`, `source`, `title` and `content`, and nothing more.

The missing piece is the optional `citations` field. Citations are disabled by default, so leaving the field out switches them off. It is an object with a boolean `enabled` field, and it has to be set explicitly:

```json
{
  "type": "search_result",
  "source": "kb://swarm-guide",
  "title": "Spring Swarm Control",
  "content": [
    {"type": "text", "text": "Inspect hives for queen cells weekly in spring."}
  ],
  "citations": {"enabled": true}
}
```

Turning it on for a few guides as a trial is not an option. All search results in a request must use the same setting, so every block gets citations or none does.